**Steering Claude mid-task in Claude Code**

Redirecting Claude in real time, by sending it a message before it had finished working, became possible in Claude Code on May 13, 2025. A related ability had appeared about three weeks earlier, on April 21, 2025, when hitting Enter while Claude was busy queued up an additional message. Queuing with Enter came in version 0.2.75, and real-time steering came in version 0.2.108.